# Briefing: Miggo in the Claude marketplace

**What it is.** Miggo is a listing in the Claude marketplace, found at claude.com/marketplace/plugins/miggo. It is an MCP server, meaning a server that gives Claude a set of named tools to call, and it is built for Miggo's public API. Its purpose is to connect Claude to a user's own Miggo security environment.

**What it reaches.** Six kinds of data can be queried through the server:

- services
- endpoints
- vulnerabilities
- findings
- dependencies
- third-party integrations

**How large it is.** The listing calls Miggo an extension and puts its size at 25 tools. Those tools are described as a way to explore and analyze an organization's application security posture, and the six kinds of data above are the parts of that posture the description names.

**What it is for.** According to the listing, the user works in natural language, and four jobs are named. The first is assessing risk. The second is investigating threats. The third is onboarding security teams, and the fourth is prioritizing remediation. The listing says this work extends across the user's entire environment. In its own words: "Use natural language to assess risk, investigate threats, onboard security teams, and prioritize remediation across your entire environment."

**Whose claims these are.** Both the count of 25 tools and the four jobs come from the description on Miggo's marketplace listing.